An analyst has Claude Code query a reporting tool that is connected as an MCP server, meaning an external service attached through the open MCP standard. A request fails with a line about saved credentials, and she can't tell which kind of problem to look up.

The Claude Code error reference treats MCP server credential messages as authentication errors. Among those listed under Authentication are:

- `MCP server "<name>" requires re-authorization (token expired)`
- `Couldn't read the stored credentials for MCP server "<name>", so the request didn't run`
- `A request to MCP server "<name>" was sent without your stored credentials`

The wording tells her what happened. The first reports an expired token. The second means the request never ran because Claude Code couldn't read the saved credentials. The third means the request did go out, but her stored credentials weren't attached to it.